A language-learning app has one helper function that builds every Claude request. It was written for the live chat tutor, so it always turns on streaming. Now the team wants to produce 30,000 practice exercises overnight at half price, and a developer plans to reuse the helper unchanged.

The overnight work belongs in Claude's Message Batches API, which runs Messages API requests asynchronously, but the helper needs a separate path for it. A request inside a batch can't set any of these:

- `stream`
- `speed`
- `fallbacks`
- `max_tokens: 0`

Async tools are also unavailable in a batch request, meaning the wait tool or `status` on a `tool_result`.

The developer should leave those settings out of each request's `params` object and give `max_tokens` a nonzero value such as `16000`. Most other Messages API features, including vision, tools and caching, are supported.